A heating-repair company built a keyword matcher that scans technicians' questions and splices in troubleshooting text: "pilot light" triggers one block, "heat pump" another. It misses any wording nobody anticipated.

Skills in Claude Managed Agents fit here. A skill is a reusable, filesystem-based resource that gives an agent domain-specific expertise: workflows, context and best practices. Skills turn a general-purpose agent into a specialist, and the agent uses them automatically when they are relevant to the task at hand, so the matcher can go.

The developer creates the repair procedures as a custom skill through the Skills API and attaches it with the TypeScript SDK's beta client:

```ts
const agent = await client.beta.agents.create(
  {
    name: "Heating Repair Agent",
    model: "claude-opus-5-6",
    system: "You assist heating technicians.",
    skills: [
      { type: "custom", skill_id: "skill_abc123", version: "latest" },
    ],
  }
);
```